**validate-plugins invariants are shape-agnostic**

The `validate-plugins` action in anthropics/claude-plugins-community checks Claude plugin marketplace files against invariants, static security and policy rules that are intentionally stricter than the canonical schema. These invariants are shape-agnostic. They apply to whichever fields are present on a marketplace entry's `source` field. As a result, new source kinds added by the Claude Code CLI are hardened automatically.